**Is dropping Claude Opus 5.5 to `low` effort basically the same workload as running Claude Sonnet 5.5 untouched?**

No, Opus 5.5 at `low` did noticeably less work. Effort is a per-request setting that trades cost for intelligence, and Sonnet 5.5 defaults to `high`. Anthropic ran both models on a 478-problem subset of SWE-bench Pro, a coding benchmark, pooling two runs at each setting. Per task, Claude Opus 5.5 at `low` produced a little over half of the output tokens that Claude Sonnet 5.5 produced at `high`. It also used a little over a third of Sonnet 5.5's cache reads, which are input tokens served from the prompt cache. These figures describe token volume on that coding subset, at those two settings.